**Q: Approvals happen inside a chat, and chats use our key. Surely a saved approval for a connector's skill is CMEK-encrypted too on Claude Enterprise?**

It isn't. When skills from connectors are on, a user can select **Always allow** to let Claude load one of a connector's skills. Anthropic saves that choice for the individual user, and the saved record is encrypted with Anthropic's key, not with your organization's customer-managed encryption key (CMEK).

Along with the choice, the record includes the connector's ID and the skill's name and version.

Your reasoning holds for chat content in general, which is encrypted with your key, skills and plugins included. Connector-provided skills have two exceptions: these saved approvals and the cached lists of each connector's skills.